While filling in a vendor list, an office administrator at a wealth firm reaches the column asking what kind of business each supplier is. For the maker of the firm's new advisor plugin, she is unsure whether to write some kind of financial company. The disclosure for Claude for Financial Advisors states that Anthropic "is a technology provider only." It says Anthropic is not acting as, or holding itself out as, an investment adviser, broker-dealer, bank, lender, fiduciary, insurance intermediary, payment services provider or other regulated financial services provider. What Anthropic says it supplies is an AI-powered technology service that assists financial professionals with tasks such as research, analysis and drafting. Going by that disclosure, "technology provider" is the entry that fits.